Three outcomes are possible when Python code handles `str_replace` for the Claude API's text editor tool, and `content.count(old_text)` decides among them. Zero gives "Error: No match found", more than one gives an error stating the count, and exactly one leads to the edit and "Successfully replaced text". The function `safe_replace` puts the branches together:

```python
def safe_replace(file_path, old_text, new_text):
    with open(file_path, "r", encoding="utf-8") as f:
        content = f.read()

    count = content.count(old_text)
    if count == 0:
        return "Error: No match found"
    elif count > 1:
        return f"Error: Found {count} matches"
    else:
        new_content = content.replace(old_text, new_text)
        with open(file_path, "w", encoding="utf-8", errors="replace") as f:
            f.write(new_content)
        return "Successfully replaced text"
```